**Q: Switching from server-side fallback to the SDK middleware for Claude refusals. Can the entries move over unchanged? Each has `speed: "standard"`.**

A: Change the `speed` value as you move them. In server-side fallback, `"standard"` on an entry runs that attempt at standard speed. Client-side fallback, in which the SDK's refusal fallback middleware retries a refused request on another model, calls for `null` on each entry, not `"standard"`. A null value removes `speed` from the retry, so the fallback model answers at standard speed. In the Python SDK the entry looks like this:

```python
BetaRefusalFallbackMiddleware([{"model": "claude-opus-4-8", "speed": None}])
```

Don't simply delete the key either. A middleware entry that leaves `speed` out retries a fast mode request at `"fast"`, which returns a 400 error on a model with no fast mode.